# Worked Example: Placing and Moving a Podcast Guest with the Zoom Layers API

A meeting host wants a podcast layout in a Zoom app built on the Zoom Apps SDK's Layers API. The calls below follow the reference in the Zoom plugin of anthropics/knowledge-work-plugins.

First the host opens an immersive context. The `view` option is required. The optional `defaultCutout` of `'person'` gives Team mode, which removes backgrounds, and becomes the default for every `drawParticipant()` call in this context. Using `'rectangle'` would give Presentation mode, which keeps backgrounds, while `{ view: 'camera' }` would affect only the user's own stream.

```javascript
await zoomSdk.runRenderingContext({ view: 'immersive', defaultCutout: 'person' });

await zoomSdk.drawParticipant({
  participantUUID: uuid,
  x: 40, y: 100,
  width: 580, height: 500,
  zIndex: 1
});
```

`drawParticipant` positions a participant's video feed on the canvas and returns `Promise<GeneralMessageResponse>`. The guest is identified by the meeting-specific `participantUUID`, since `participantId` is deprecated. No `cutout` is passed, so the context default applies. Omitting the geometry would have given `x` and `y` of `"0px"`, `width` and `height` of `"100%"` with aspect ratio maintained, and `zIndex` of `1`, where higher values sit on top.

The plain numbers here are raw physical pixels. The `PixelValue` type also accepts `"100px"` for CSS reference pixels and `"50%"` for a percentage of the container or view.

Later the host moves the guest. No in-place update exists, so the app clears the element and draws it again:

```javascript
await zoomSdk.clearParticipant({ participantUUID: uuid });
await zoomSdk.drawParticipant({ participantUUID: uuid, x: 100, y: 200, width: 640, height: 480, zIndex: 1 });
```